The prompt caching pattern for a large system prompt shared across many Claude API requests uses a breakpoint on the last system text block. The breakpoint is the `cache_control` field:

```json
"system": [
  {"type": "text", "text": "<large shared prompt>", "cache_control": {"type": "ephemeral"}}
]
```

If the request has tools, they render before `system`, so this marker caches the tools and the system prompt together.